The pairing of the `org:manage_tunnels` scope with the header `anthropic-beta: mcp-tunnels-2026-05-19` remains valid for existing MCP tunnel integrations, but only while a migration window is open. Removal follows that window, and new integrations should use `/v1/tunnels` on the Claude API. This temporary allowance applies to the deprecated Admin API endpoint at `/v1/organizations/tunnels/{tunnel_id}/reveal_token`, called Reveal Tunnel Token, which hands back a tunnel's connection token.